**A Console edit lands while the agent is revising the same note**

You correct a memory in the Claude Console. Before the worker syncs again, an agent in a self-hosted sandbox edits its local file for that memory, and the tool call succeeds. At the next sync your correction stays and the agent's revision is gone, because the worker overwrites the file with the stored version. In Claude Managed Agents (beta), this is the conflict case where the store and the sandbox both changed, for a store attached with `access: "read_write"`.